**Q: We have an antibody programme starting up. Binder Gauntlet handles binders, so it should cover antibodies too, right?**

No. The guide for Anthropic's `binder-gauntlet` skill is about de novo miniprotein binders, and it says it does not suit antibody or peptide design, which use different tools. It lists three other poor fits. One is anyone who wants a sequence to order without reviewing the models. Another is a target with no experimental structure of the domain of interest, since the workflow starts from a target domain with a public structure. The last is any target or purpose outside your declared use case.